App Attest, one of the ways to authenticate on Claude Platform, applies to apps built for iOS and macOS. You register the app, and it can then call Claude straight from the device. The method gives the app a short-lived access token for one workspace in your organization, with no key to create, copy, or rotate, and it reaches Messages and token counting.